**Decision guide: choosing names and fields in a Zoom Phone integration**

The recommendations and dates below come from the Zoom Phone migration notes in the Zoom plugin, a partner-built Claude plugin published in the anthropics/knowledge-work-plugins GitHub repository. Find the situation that matches your work.

**You are designing storage for call data.** The plugin's compatibility strategy recommends standardizing on three storage fields: `call_id`, `call_history_uuid` and `call_element_id`.

**You are building a new feature or schema.** Prefer v3 naming. The plugin applies this preference to all new features and schemas.

**Your existing code has to work through a transition window.** For this period the plugin recommends adding adapters for old and new field names, meaning code that translates one name to the other.

**Your code reads the `call_log` or `call_path` array.** Both are legacy array fields, and the plugin's timeline, which it extracted from the docs, gives November 2026 as the deprecation date for each of them. Since the month is the same, work on the two arrays can be scheduled against one date.

**Your code calls the call history detail endpoint.** The plugin's API migration map sends `GET /phone/call_history_detail/{callHistoryId}` to a call element endpoint:

```
GET /phone/call_element/{call_element_id}
```

The parameter in the new path, `call_element_id`, has the same name as one of the three recommended storage fields. The older parameter name, `callHistoryId`, does not appear among those three fields.